Surfacing new insights about risk and forming opinions on exposure across asset classes are the goals of an AI teammate that Anthropic announced in August 2026. The teammate is not meant to operate alone: human risk managers at the investment firm Millennium work beside it and supervise it. Anthropic and Millennium call it a digital risk analyst, and it is built with Claude.